To have Claude Code set up an M5Stack Cardputer-Adv from the Code-with-Claude Makers kit, the user first installs the plugin that carries the onboarding command and skills. That plugin comes from Anthropic's `claude-plugins-official` marketplace, and the install line names both the plugin and the marketplace:

```
/plugin install cwc-makers@claude-plugins-official
```

Running this in Claude Code brings in the plugin called cwc-makers.